At the close of a quarter, an accountant at a video-interview startup asks an engineer to pull per-session figures for all three months straight from Zoom's built-in analytics. The engineer first checks how far back those records go.

According to the Zoom plugin's Minutes Calculation for Billing guide, data from the Zoom Video SDK Session Quality API is retained for 30 days. The guide calls this API its recommended and most accurate way to track Video SDK usage; its examples query endpoints such as `https://api.zoom.us/v2/videosdk/sessions`.

A 30-day window does not cover a quarter, so figures for the first two months fall outside the stated retention. For future quarters, the engineer needs to collect session data within those 30 days and keep it. The same retention table lists webhook events as "Store your own", another record that the developer keeps.